Kwame, a tech lead, wants his team's Claude Code plugin to check tool calls and load project context automatically, but he does not know where to begin.

What he needs are hooks, which are automations that run in response to Claude Code events. The hook-development skill in Anthropic's plugin-dev toolkit lays out a nine-step implementation workflow, and its first four steps get him started:

1. Identify the events to hook into, such as PreToolUse, Stop or SessionStart.
2. Decide between prompt-based hooks, which are flexible, and command hooks, which are deterministic.
3. Write the hook configuration in `hooks/hooks.json`.
4. Create hook scripts for any command hooks.

For Kwame's goals, PreToolUse fires before a tool runs and suits validation, while SessionStart fires when a session begins and suits context loading.